**Upgrade the Bedrock SDK or add the user profile ID by hand**

An older SDK for Claude on Amazon Bedrock (`bedrock-runtime`) leaves you two ways to attribute requests to end customers. You can add the user profile ID yourself, since the older version otherwise sends unattributed requests. Or you can upgrade, after first checking which models require an earlier SDK version. The latest `AnthropicBedrock` takes the ID like the `bedrock-mantle` client, where the Python argument reads:

```python
user_profile_id="uprof_011CZkZCu8hGbp5mYRQgUmz9"
```

The same client is `BedrockBackend` in Java, `AnthropicBedrockClient` in C#, `bedrock::Client` in Rust, `Anthropic::BedrockClient` in Ruby, `Bedrock\Client` in PHP and `bedrock.WithLoadDefaultConfig()` in Go.